**Allowing merges, pushes and deletions on GitHub**

To allow `delete_repository`, `delete_file`, `merge_pull_request`, `push_files`, `create_or_update_file`, `pull_request_review_write` or `actions_run_trigger` in Claude Desktop on 3P (third-party), an administrator has to name the tool individually. The named `allow` counts only when it comes from the Admin Console, from MDM (device management), or from a server that MDM names. These GitHub connector tools are the ones that a wildcard or `"*"` `allow` in `toolPolicy` leaves uncovered.